After comparing candidates, the team behind a sheet-music practice coach has its heart set on Claude Opus 5.6. Their first Claude API call fails with a 400 `invalid_request_error` saying that data retention must be enabled, and they assume the choice is between storing requests for 30 days and abandoning the model.

Claude Opus 5.6 has a further option. An organization that wants to keep zero data retention can check whether it can become eligible for that model under Legacy ZDR, the legacy zero data retention arrangement. Eligibility is something to verify, and it isn't guaranteed. The option is specific to Claude Opus 5.6.

It is worth checking before enabling 30-day retention, since that setting covers the workspace's requests to every model. If eligibility doesn't work out, Enterprise Frontier Safeguards (for organizations that qualify) or Claude Opus 5.5, which has no retention requirement, keeps zero data retention.